A market-research agent already uses the built-in search and fetch tools with tuned settings. Its developer adds an outside server and copies one of those built-in entries as a template, expecting the same options to carry over.

In Claude Managed Agents (beta), the two kinds of entry differ. Tools from a Model Context Protocol (MCP) server are configured in the `configs` array of an `mcp_toolset`. Unlike entries in the built-in agent toolset, these take no `type` field. The web settings available on `web_search` and `web_fetch` don't apply to MCP tools either. Only `name`, `enabled`, and `permission_policy` are accepted:

```json
{
  "type": "mcp_toolset",
  "mcp_server_name": "github",
  "configs": [{ "name": "list_issues", "enabled": true }]
}
```

The `type` shown belongs to the toolset itself, and the entry inside `configs` has none.